**We have two Claude workloads: a three-turn FAQ bot and an agent that loops for ages. Which one should try message threads first?**

Start with the agent, since long agent loops benefit most. In an ordinary Messages API conversation, each turn uploads the entire history, and the API validates and tokenizes all of it again. A message thread, currently in beta under the header `message-threads-2026-08-12`, has the server hold the conversation for a short time. Your requests shrink to the new messages, and most of the validating and tokenizing applies to the new turn alone.

The visible effect is on time to first token, the delay before output begins. It stays lower and steadier as the conversation grows.